**Q: Other than the beta flag, which headers does agent creation take? I have more than one workspace, if that matters.**

The Create Agent endpoint (`POST /v1/agents`), part of the Managed Agents beta in the Claude API, accepts two headers besides `anthropic-beta`: `anthropic-version` and `anthropic-workspace-id`. Both are strings and both are optional, so a request may leave either out. The workspace-related one is `anthropic-workspace-id`.

The `anthropic-beta` header is different in two ways. It holds an array of beta names rather than a single string, and because the endpoint is in beta, a Create Agent request must include `managed-agents-2026-04-01` in it.